Trust, gained through craft, care and obsession, is the most underrated advantage in AI according to the working thesis of one founder on Anthropic's Problem Solvers page. He advised founders working with Anthropic to dig into a partnership, ask for help and spend time with the team, whom he called "humans who really care." Both the thesis and the advice come from Anton Osika, co-founder and CEO of Lovable.